**I'm new to skill-creator and opened a benchmark.json for the first time. How can I tell which skill was tested, when, and how many times each eval was repeated?**

Look at the `metadata` object. In the `benchmark.json` file that Anthropic's skill-creator skill produces in Benchmark mode, `metadata` holds information about the benchmark run. `skill_name` names the skill, `timestamp` says when the benchmark was run, `evals_run` lists eval names or IDs, and `runs_per_configuration` gives the number of runs per config, for example 3. The example in `schemas.md` also includes `skill_path`, `executor_model` and `analyzer_model`:

```json
"metadata": {
  "skill_name": "pdf",
  "skill_path": "/path/to/pdf",
  "executor_model": "claude-sonnet-4-20250514",
  "analyzer_model": "most-capable-model",
  "timestamp": "2026-01-15T10:30:00Z",
  "evals_run": [1, 2, 3],
  "runs_per_configuration": 3
}
```